`models.settings` is where to lower output tokens for `claude-opus-4-6` and `claude-opus-4-7` when self-hosted Claude Managed Agents is upgraded from 0.16.0 or earlier. This applies if those models run through a model gateway or Amazon Bedrock and requests for 128,000 output tokens are refused or throttled there. In that case, set `max_tokens: 64000` for those models.